**Once the circuit breaker opens, traffic just flows through to Claude, right? That's how I read "stops enforcement" in Inference hooks.**

Only if you configured it that way. The circuit breaker in Claude Enterprise Inference hooks trips after sustained failures attributable to your AI security server, the endpoint that returns allow or deny verdicts. From then on the server isn't contacted, and your **Failure handling** choice decides the outcome of every inspected request.

With **Block the request** selected, the result is the opposite of what you expect: users in your organization are blocked until the breaker resets, either through automatic recovery or because you fix the server and turn **Enforce verdicts** back on. Review that choice with an extended outage in mind.